**Q: Which controls actually stop an attack instead of slowing it down?**

Anthropic's guide on Zero Trust for AI agents evaluates controls with its "impossible, not tedious" test, which asks whether a control makes an attack impossible or merely tedious. The guide says the controls that survive share a pattern and names four:

- hardware-bound credentials
- expiring tokens
- cryptographic identity
- network paths that do not exist, rather than paths that are merely inconvenient

By contrast, the guide says friction-based mitigations such as rate limits and non-standard ports degrade significantly against an adversary that can grind through tedious steps at scale.